Why would a team write to Anthropic support about its connector rather than submit it in the Claude Console? For sign-up from your connector, the beta feature behind the **Continue with Claude** dialog box that appears when people add a connector, certain data settings on the Console organization make a Console submission impossible. Support is the contact in those cases, and zero data retention is one of the settings responsible.